**A curl command for an enrollment link**

*Before writing any code, I'd like to try this from my terminal. How do I ask the Claude API for an enrollment link for one of my user profiles using curl?*

Call the beta Create Action URL endpoint. Set `USER_PROFILE_ID` to the profile's ID (`uprof_...`) and `ANTHROPIC_API_KEY` to your API key, then run:

```bash
curl https://api.anthropic.com/v1/user_profiles/$USER_PROFILE_ID/action_urls \
    -H 'Content-Type: application/json' \
    -H 'anthropic-version: 2026-10-21' \
    -H "Authorization: Bearer $ANTHROPIC_API_KEY" \
    -d '{
          "action": {
            "type": "enroll_end_user"
          }
        }'
```

The `enroll_end_user` action means that the end user the profile represents enrolls in a program. A 200 response contains `expires_at`, `type` and `url`. Give the `url` value to the end customer, and it sends them to the Verification Portal.